**Structured outputs change of Dec 21, 2026**

Anthropic's claude.com changelog entry dated Dec 21, 2026, titled "Structured outputs change on Claude Opus 5.6 and Claude Sonnet 5.6", announced that structured outputs on those two models no longer guarantee a schema match. A schema here is the response format that a developer specifies for the model's output. The entry was addressed to API accounts, and it advised developers to update their app before switching to Claude Opus 5.6 or Claude Sonnet 5.6.